# Incident review: how a workspace ended up with two summarizer agents

**Background.** `ant apply`, part of the `ant` CLI since version 1.30.0, syncs Claude API resources with files in a repository. It stores the ID of every resource it creates in a lockfile, `claude-lock.json`.

**What happened.** A developer had built a summarizer agent in the Claude Console and wanted it under code review. She retyped its configuration into `agents/summarizer.md` and ran `ant apply agents/summarizer.md`. The plan showed `create`, she approved it, and the workspace then held two agents.

**Cause.** The lockfile is the complete list of what `ant apply` manages. The command cannot adopt an existing resource, whether it came from the Console or from `ant beta:agents create`. A file that describes such an agent yields a second agent, and the original is not updated.

**Cleanup.** She deleted the file and ran `ant apply`. That printed a warning and left the duplicate in place, which is what deleting a file always does. A run with `--prune` archived the duplicate. The same flag deletes a leftover skill and archives every other kind.

**The correct route.** She downloaded the original agent with the Console's **Export as code** option. The download carries its own `claude-lock.json`, so applying it updated the resources she had built in the Console.

**Risk going forward.** Teammates were used to adjusting the agent in the Console. Now that the agent is tracked, an edit, archive or deletion made there blocks the next run: the plan ends with `This plan cannot be applied:` and a reason, and the command exits with `refusing to apply`. `--force` overwrites the edit or creates a replacement. Because it also overwrites changes that other people made, the team agreed to look for such changes before using it.